**Keeping a lost connection from hanging a multiagent run**

A dropped connection in one of many parallel Claude API conversations could stall an entire fan-out, meaning a batch of subtasks handed to subagents. Anthropic's orchestration-mode example, written with the Python SDK, confines that damage to a single subagent by limiting each of its API calls to 600 seconds. The bound covers an individual request, and it is supplied through the `timeout` argument of `client.messages.stream` using the constant `REQUEST_TIMEOUT_SECONDS`.

```python
with client.messages.stream(
    model=model,
    max_tokens=64000,
    messages=messages,
    timeout=REQUEST_TIMEOUT_SECONDS,  # 600
) as stream:
    response = stream.get_final_message()
```